**Step 5 of the prompt eval workflow: change prompt and repeat**

"Change Prompt and Repeat" is step 5 of the prompt evaluation workflow in Claude Academy's Claude with Amazon Bedrock course. It begins once a baseline score, the averaged grade of the first prompt version, has been established. You revise the prompt, for example by adding more specific instructions to guide Claude's responses, and send the new version through the entire evaluation pipeline again. Comparing the scores shows which version performs better.